**On our managed laptops, sessions under a claude.ai login used to appear in our collector. Now they don't. What changed?**

Those records would match Claude Code 2.1.331 to 2.1.333, where such sessions did send to the organization's collector. The rule now is different. On a computer whose managed settings name your organization, a session sends nothing to your OpenTelemetry collector if it doesn't use your Enterprise Admin Console connection and can use a claude.ai login or `CLAUDE_CODE_OAUTH_TOKEN` for its model requests. A collector named in the computer's managed settings gets nothing from that session either.

Other sessions outside your connection do still send to your collector on those computers: one that uses a cloud provider the developer set up, and one that uses a saved Claude Console key.